A normalization write, in the terms of the Claude Security plugin's configuration interaction audit, is a write where one configuration option's value rewrites another option's value. It is one of the five code connections that link two options in the audit's interaction map, and the audit calls it a frequent source of such links. The stated reason is that every later read of the rewritten option sees the overridden value, with nothing marking that an override took place.